**Rotating a tunnel token from a script**

A script that rotates or reveals a tunnel token cannot authenticate with an Admin API key. It needs an access token that carries the scope `workspace:manage_tunnels` and comes from Workload Identity Federation (WIF). The same credential is required to create, list or archive tunnels and to register CA (certificate authority) certificates. For MCP tunnels on Claude Platform, a research preview, every one of these operations belongs to the Tunnels REST API, located at `/v1/tunnels`.